An organization's spend limit resets on a daily, weekly or monthly window, and its `amount` is a cap on spend inside each such window. For example, the fields below cap spend at $500.00 within each daily window, since USD amounts are in cents:

```json
{
  "amount": "50000",
  "currency": "USD",
  "period": "daily"
}
```

In the response of the beta Claude API endpoint `GET /v1/organizations/spend_limits`, the window length is reported in the `period` field as `daily`, `weekly` or `monthly`.